**Troubleshooting: vector search ranks a less relevant chunk too high**

**Symptom.** A RAG pipeline that uses only semantic search (vector embeddings) returns a sensible top result, followed by one that is less relevant than another available chunk. The Claude Academy course Building with the Claude API shows this with the query "what happened with INC-2023-Q4-011?". Vector-only search put the cybersecurity incident chunk (Section 10) first, then placed financial analysis (Section 3) second, ahead of the more relevant software engineering chunk.

**Fix.** Run lexical search beside semantic search and merge the results. The course keeps embedding search in a Python class called `VectorIndex` and BM25 lexical search in one called `BM25Index`, and it combines them into a single hybrid pipeline that draws on the strengths of both.

The combining class is `Retriever`. It sends the user's query to each index it wraps, collects what they return, and fuses the lists with reciprocal rank fusion (RRF):

```
RRF_score(d) = Σ(1 / (k + rank_i(d)))
```

Each ranking contributes one term for document `d`, where `rank_i(d)` is the document's rank in ranking `i` and `k` is a constant. Chunks with larger totals are more relevant and sort toward the top.

**Result.** With the hybrid `Retriever`, the same query returned:

1. Section 10, Cybersecurity Analysis - Incident Response Report
2. Section 2, Software Engineering - Project Phoenix Stability Enhancements
3. Section 5, Legal Developments

Software engineering moved into second place, and financial analysis no longer appeared among these three. The course uses this outcome to demonstrate that semantic and lexical search together can overcome the limitations each has alone.